Auto mode in Claude Code uses a client-side safety classifier, and version 2.1.288 changed two things about it. When a conversation grows too long for the classifier to review, the conversation is now compacted instead of prompting for, or failing, every tool call. The classifier also ignores an `ANTHROPIC_DEFAULT_SONNET_MODEL` pin that names Claude Sonnet 5.5 or Opus 5.5, and it uses Claude Sonnet 5 instead.